**Is it true that Chromium works inside the Claude Code sandbox on Linux now? I test my web app in a browser and would rather not give up sandboxing.**

Yes. Anthropic's Claude Code changelog announced that Chromium can now run inside Claude Code's sandbox on Linux, and the entry lists the CLI as the surface it applies to. What makes it possible is a new setting, `sandbox.allowNestedUserNamespaces`, which lets sandboxed commands on Linux create user namespaces. Chromium needs to create those namespaces in order to run.

The setting comes with a warning from Anthropic: while it is on, code from a sandboxed command can end up running outside the sandbox, so you shouldn't rely on any of the sandbox's restrictions during that time.